**Worked example: mapping an app's actions to Zoom classic write scopes**

A developer plans a Zoom app with three actions on the user's own data: send an SMS message, mark a voicemail as read or delete it, and delete or restore recordings. Each action is matched against the classic OAuth scope lists in `classic-scopes.md`, which ships with the Zoom plugin for Claude in Anthropic's knowledge-work-plugins repository.

**Action 1, sending SMS.** The API is Post SMS message, the sole API listed under `phone_sms:write`, the scope for viewing and managing your Zoom Phone SMS information.

**Action 2, handling voicemail.** Update Voicemail Read Status and Delete a voicemail are the two APIs associated with `phone_voicemail:write`, which covers your call voicemail information.

**Action 3, handling recordings.** `recording:write` views and manages your recordings. It lists Delete meeting or webinar recordings, Delete a recording file for a meeting or webinar, Delete a meeting or webinar transcript, Recover meeting recordings and Recover a single recording. The same scope carries Get a meeting transcript, Update meeting recording settings, Update an archived file's auto-delete status, Create a recording registrant, Update a registrant's status and Update registration questions.

The matched scopes are:

```
phone_sms:write
phone_voicemail:write
recording:write
```

**Variation: acting for all users.** Each scope has an admin counterpart that reaches all users. `phone_sms:write:admin` again lists only Post SMS message, and `phone_voicemail:write:admin` lists the same two voicemail APIs. `recording:write:admin` is the one whose list grows, since it adds Delete a meeting's archived files to everything under `recording:write`.